Human approval by itself will not catch every case of overreach, hijacking and misuse by or of an AI agent, Anthropic says. For that reason the company builds its agent security on a harder starting point, which is that any one layer of defense can fail. Anthropic stated this position on the page for "How Anthropic secures its agents," a webinar scheduled for January 20, 2027.